# Decision guide: which Windows rule should allow the Claude Desktop agent helper?

Claude Desktop on third-party (3P) starts chats, tasks, and Code sessions through the agent helper. With the standard Windows installer, the helper is the file below, and its Authenticode signature names the publisher `Anthropic, PBC`.

```
%LOCALAPPDATA%\Claude-3p\claude-code\<version>\<build-id>\claude.exe
```

The right kind of allow rule depends on what your security tool matches.

**You use AppLocker.** Choose a publisher rule, not a path rule. A publisher rule matches the publisher name. Anthropic's signing certificates issued in October 2025 and October 2026 both carry the name `Anthropic, PBC`, so the name matches either one.

**You use Defender ASR with certificate indicators.** A Microsoft Defender for Endpoint certificate indicator matches a single certificate and does not match on the publisher name. You therefore need a separate indicator for each of these certificates, plus a new one every time Anthropic renews its signing certificate:

| Issued | SHA-1 thumbprint |
|---|---|
| October 2026 | `60C2D9C51F09822FFF4F194DE9EEDB67451292D1` |
| October 2025 | `0D7581D2C51C59DF686C3000C70BF543F9F6C6CB` |

Get the certificates by exporting them from the signatures on two things: the Claude Desktop installer and the helper that your devices run. Before adding a certificate, compare its SHA-1 thumbprint with the table.

**How the two differ in upkeep.** An AppLocker publisher rule covers both listed certificates through their shared name. Certificate indicators are counted per certificate: two for the listed certificates, and one more at each renewal.